A solar installer wants its internal search tool to pick up new messages in staff Cowork conversations without downloading everything each time.

The Compliance API for Claude Enterprise supports this for local sessions (those on users' machines) through the `updated_at.gte` filter. If the previous run started at 09:00 UTC, the next bound goes a few minutes earlier:

```bash
curl --fail-with-body -sS -G \
  "https://api.anthropic.com/v1/compliance/apps/sessions/local" \
  -H "x-api-key: $ANTHROPIC_COMPLIANCE_ACCESS_KEY" \
  -H "anthropic-version: 2026-10-21" \
  --data-urlencode "updated_at.gte=2026-07-09T08:55:00Z"
```

The tool then deduplicates the sessions on `id`, re-fetches each transcript, and deduplicates the messages on `id`.

The overlap is needed because a new call becomes queryable only after a short processing delay. With the bound at exactly 09:00, a session whose final call was still indexing then is dropped silently and permanently: once the bound passes that call, no later run returns it.